**Can I create or edit custom roles for our Claude Enterprise org through the Admin API? I'd like to provision them from a script.**

No. In a Claude Enterprise (claude.ai) organization, the Admin API gives you read access to custom roles and nothing more. The endpoints under `/v1/organizations/rbac_roles` work as a catalog: they tell you which custom roles exist and which permissions each one grants. What comes back belongs to your own organization.

A role gets into that catalog in one of two ways. Either it was defined in claude.ai organization settings (https://claude.ai/admin-settings), or Anthropic provisioned it. To manage roles, go to organization settings. Your script can still list roles and inspect their permissions, for example to produce a report. These endpoints exist only for Claude Enterprise, so Claude Console organizations can't call them.